A server that won't connect is the result of skipping the relaunch after installing Anthropic's browser test channel for Claude Code. Installation alone is not enough, since the session must be closed and a fresh one launched with the channel flag:

```sh
claude --channels plugin:fakechat@claude-plugins-official
```

The value passed to `--channels` identifies the plugin in question, fakechat, from the `claude-plugins-official` marketplace.